**Every new session, my Claude agent re-reads the whole repo. How do I stop that?**

*It also reopens choices we settled days ago, which is maddening. I have the memory tool turned on.*

Use the memory tool's multisession software development pattern, and give each session a fixed opening and closing step. It assumes that a first session has already created memory files, including a progress log and a feature checklist.

At the start, the session reads those files. Project state comes back from them, with no need to explore the code base again or retrace earlier decisions.

Before finishing, the session updates the progress log with what it completed and what remains. That closing update gives the next session an accurate place to start.